**My own research agent browses the live web and runs scripts. How close is that to Anthropic's DeepResearch Bench II setup?**

**Answer:** The setups differ. In the November 2026 runs, the Claude agent had only search and fetch tools hosted by the evaluation harness, and no shell. Those tools covered an Anthropic web index with nothing dated after March 17, 2026. Each task's source article and the benchmark's own paper and dataset were filtered out, and about a quarter of fetches returned an error.

The agent made 12 to 33 searches per task, counting refused attempts. Reported costs are the model's own tokens at list prices, because the harness's tools add no charges.